**The preview step of contact-actions**

Before a filter run, the Common Room contact-actions skill has Claude call commonroom_list_objects with the final filter and `"recordCount"` in properties to get the total. Claude then shows the seller that count, a plain-language summary of the filter, the exclusions, and 5–10 sample rows with the signal that qualified each. More than 1,000 matches means the audience must be narrowed, since the action would refuse the run. With fewer than 5 matches, Claude offers to widen it.